A restaurant chain's staff helper answers questions from an uploaded menu PDF. Prices changed this week, and the developer is hunting for a way to overwrite the stored menu in place and retitle it for the new season.

No such operation exists in the Files API on Claude Platform: once uploaded, a file cannot be modified or renamed. To change the content, she uploads the revised menu as a new file and deletes the old one. The new upload receives its own unique `file_id`, so her app must put that ID in the `document` block of its Messages requests from then on. Removing the outdated menu in the Python SDK, with `file_id` holding the old ID, looks like this:

```python
client.files.delete(file_id)
```

Deleted files cannot be recovered, so she should confirm which ID she is passing.